# Recipe: a class-based Claude program with mixed configuration

This recipe suits a Java project on a JDK earlier than 25 that takes its Anthropic Java SDK settings from the environment but also passes an API key in code.

```java
import com.anthropic.client.AnthropicClient;
import com.anthropic.client.okhttp.AnthropicOkHttpClient;
import com.anthropic.models.messages.Message;
import com.anthropic.models.messages.MessageCreateParams;
import com.anthropic.models.messages.Model;

public class AskClaude {
    public static void main(String[] args) {
        AnthropicClient client = AnthropicOkHttpClient.builder()
            .fromEnv()
            .apiKey("my-anthropic-api-key")
            .build();

        MessageCreateParams params = MessageCreateParams.builder()
            .maxTokens(1024L)
            .addUserMessage("Suggest a name for a chess club.")
            .model(Model.CLAUDE_OPUS_5_6)
            .build();

        Message message = client.messages().create(params);

        message.content().forEach(contentBlock ->
            contentBlock.text().ifPresent(textBlock -> System.out.println(textBlock.text())));
    }
}
```

**Configuration.** Starting from `builder()` instead of the static `AnthropicOkHttpClient.fromEnv()` leaves room for both approaches. The `.fromEnv()` step loads system properties or environment variables, and `.apiKey(...)` then sets an option explicitly.

**Request.** `MessageCreateParams` describes what is sent: a token limit through `maxTokens`, the user's words through `addUserMessage` and the model through `model`. The finished object goes to `client.messages().create(params)`, which hands back a `Message`.

**Reply.** To get at the words, loop over `message.content()`. Each content block exposes an optional text block through `text()`, and a second `text()` call on that text block yields the value to print.

**JDK style.** The class wrapper and `System.out.println(...)` stand in for the bare `void main()` and `IO.println()` of Anthropic's JDK 25 compact source examples.